**The `version` field in `server.json` (MCP Registry)**

The top-level `version` field of `server.json` holds the version string of a Model Context Protocol (MCP) server published to the MCP Registry, which is currently in preview. Defining it is mandatory: servers MUST include it. It sits beside `$schema`, `name`, `title`, `description` and `packages`.

```json
{
  "$schema": "https://static.modelcontextprotocol.io/schemas/2025-12-11/server.schema.json",
  "name": "io.github.username/email-integration-mcp",
  "title": "Email Integration",
  "description": "Send emails and manage email accounts",
  "version": "1.0.0",
  "packages": [
    {
      "registryType": "npm",
      "identifier": "@username/email-integration-mcp",
      "version": "1.0.0",
      "transport": {
        "type": "stdio"
      }
    }
  ]
}
```

Here the server's version string is `1.0.0`.